**Why the Vertex AI course's reminder never fires**

Running the Python reminder example from Claude Academy's Vertex AI course produces a printed line like "Setting the following reminder for 2050-06-27T00:00:00: Doctor's appointment", yet no system reminder is created. The output is just a confirmation that shows the timestamp and content passed to the tool when Claude called it. The function responsible is a stand-in for a real reminder feature, and its name is `set_reminder`.